**What is `private.icloud.com`? It's showing up in my users table, and those people never typed an address into my app. They used sign in with Claude.**

Those are Apple relay addresses. With signing in with Claude, which is in beta, the ID token's `email` claim holds the address on the person's Claude account, and it's present when your authorization request includes the `email` scope. That address can be an Apple relay on `private.icloud.com` or `privaterelay.appleid.com`, so check for both domains.

The practical catch is delivery: messages that your app sends might not reach a relay address. When you see either domain, ask the person for a contact address to use for your messages.